A developer who runs a Claude 4.5 model in Claude Managed Agents can't raise or lower the number of tokens budgeted for thinking. The platform fixes that budget, and the agent offers no `thinking` field through which to adjust it. Budgeted thinking of this kind is called extended thinking. Claude 4.5 models are the one exception in Managed Agents, since all other models there use adaptive thinking, where Claude decides whether and how much to think.